The `memo` skill belongs to the legal-clinic plugin, titled Claude for Law School Clinics, in Anthropic's GitHub repository anthropics/claude-for-legal. It produces a case analysis memo scaffolded in IRAC form (Issue, Rule, Application, Conclusion) and flags the research gaps. Its own description calls the output "the scaffold, not the analysis." The intended users are law clinic students who need to scaffold a case analysis memo, write up their analysis, or build an IRAC memo for a case.